**#community-moderators vote on a new MCP Working Group**

The private #community-moderators Discord channel hosts the vote that approves a new Model Context Protocol (MCP) Working Group. Under SEP-1302 (created 2025-08-05, Final, preserved as a historical record), a community moderator first reviews the proposed group and then calls the vote there. A majority positive vote by members over a 72-hour period approves creation. The result is not permanent: it can be reversed at any time, for example after more input comes in, and core and lead maintainers can veto it.